**Q: I thought Converse and InvokeModel were interchangeable ways to reach Claude on bedrock-runtime. Surely either one can carry a late system instruction in the message list?**

They aren't interchangeable for this feature. A late system instruction is a mid-conversation system message: a `{"role": "system"}` entry appended to `messages` at the point where the instruction starts to apply, leaving the top-level `system` field and the cached prompt prefix unchanged. On Amazon Bedrock (bedrock-runtime), these messages work through InvokeModel only. Converse is explicitly excluded.

Any code path that needs the feature therefore has to call InvokeModel. The restriction belongs to the platform, so it covers every model supported there, and changing from Claude Opus 5.5 to Claude Sonnet 5.6, for example, won't open up Converse.